To turn five section ratings into one number, the Brand Voice plugin for Claude Cowork first converts each rating, with High worth 1.0, Medium worth 0.6 and Low worth 0.3. Each value is then multiplied by its section's weight: 10% for Language Patterns, 15% for Terminology, 20% for the Tone Matrix, 25% for the Messaging Framework and 30% for Voice Attributes. A Medium Tone Matrix, for instance, contributes 0.6 x 0.20 = 0.12. The resulting weighted average is what the Tribe AI plugin's methodology calls aggregate confidence for the generated brand guidelines.